Pasting a Google Doc link and dragging and dropping a file are two alternative ways to share a contract with Claude. With the first, the link to the Google Doc goes directly into the prompt. With the second, the contract file is dropped into the chat box area. Either one can be used in place of clicking the (+) button in the chat bar and browsing through Google Drive files.